While reviewing a teammate's pull request, Tomasz notices that the draft `server.json` for their MCP Registry listing has a `headers` array sitting beside `name`, `title` and `version`. The teammate wanted Model Context Protocol (MCP) clients to send an API key to the team's hosted server and guessed at the location.

Tomasz asks for the array to be moved. In the MCP Registry, which is in preview, `headers` belongs inside an individual entry of the `remotes` array, the list of a server's remote endpoints. It sits next to that entry's `type` and `url`, not at the top level of the file:

```json
{
  "$schema": "https://static.modelcontextprotocol.io/schemas/2025-12-11/server.schema.json",
  "name": "com.example/acme-analytics",
  "title": "ACME Analytics",
  "description": "Real-time business intelligence and reporting platform",
  "version": "2.0.0",
  "remotes": [
    {
      "type": "streamable-http",
      "url": "https://analytics.example.com/mcp",
      "headers": [
        {
          "name": "X-API-Key",
          "description": "API key for authentication",
          "isRequired": true,
          "isSecret": true
        }
      ]
    }
  ]
}
```